After a corruption error, a mobile developer opens the Claude Code configuration file in his home directory and finds that his tool connections are no longer in it. He had set up several and can't remember them all.

Older copies of `~/.claude.json` may still hold them. He looks in `~/.claude/backups/` and in his home directory for a `.claude.json.corrupted.<timestamp>` file that still has his configuration, fixes its JSON, and copies it over `~/.claude.json`. If he can't find or fix one, he tries the same steps with a `.claude.json.backup.<timestamp>` file that has his configuration. When no copy has it, the remaining route is to rename `~/.claude.json` and add his MCP servers again with `claude mcp add`.